**Q: I'm building an inventory page that enumerates our batches, models, files, and skills. What does it need to be allowed to do?**

Each collection route in Claude Models on Google Cloud (Anthropic managed) has its own `list` permission:

| Route | Permission |
| --- | --- |
| `GET /v1/messages/batches` | `messageBatches.list` |
| `GET /v1/models` | `models.list` |
| `GET /v1/files` | `files.list` |
| `GET /v1/skills` | `skills.list` |

The Claude Admin, Claude User, and Claude Viewer roles hold all four, so `roles/claude.viewer` is enough for an inventory page. If the page also fetches a single model with `GET /v1/models/{model_id}`, that call needs a different permission, `models.get`. The same three roles include it, so the role you grant doesn't have to change.